**`/reload-plugins` without an interactive terminal**

`/reload-plugins`, the Claude Code command that applies plugin changes, also runs in sessions that have no interactive terminal. Examples are the desktop app, the Agent SDK and non-interactive mode with `-p`. The command has to be typed into the session directly, and it requires Claude Code v2.1.260 or later. In these sessions there is one limit: the reload applies everything except plugin MCP server changes.